**Q: My head of sales keeps asking for Claude usage reports on her department. I assumed I'd have to make her an admin, which I really don't want to do. Any way around that?**

You don't need to make her an admin. On Claude Enterprise, smart reports show how an organization uses Claude, and delegated access lets team leads or department heads run them without admin status. Her access as a delegate is limited in two ways. She can report only on the groups, departments, or cost centers assigned to her, and a whole-organization option never appears for her. She also sees only the reports she ran herself, plus any that other people share with her.